Whether an app needs a wrapper around the Zoom Video SDK for Windows, a C++ library, depends on its UI framework. The video-sdk/windows skill of the partner-built Zoom plugin lays out three cases. Direct SDK access with the Canvas API is the route for a native C++ Win32 app. The two .NET frameworks each reach the SDK through a C++/CLI wrapper: pairing the wrapper with Raw Data is the WinForms option, and pairing it with BitmapSource is the WPF option.